Numbered references let a reader match each point in Claude's review of a privacy policy to the wording behind it. To get them, the prompt first requests the exact quotes most relevant to GDPR and CCPA compliance, with "No relevant quotes found." as the stated reply when none turn up. It then requests the compliance analysis, citing the quotes by number and based on those extracts alone. The review is an application of using direct quotes for factual grounding, a basic strategy against hallucinations (false or context-inconsistent statements), and its critical findings still call for validation.